**Q: Bash snippet to start a Claude Code session and resume it later?**

Two commands cover it:

```bash
session_id=$(claude -p "Start a review" --output-format json | jq -r '.session_id')
claude -p "Continue that review" --resume "$session_id"
```

The first line runs Claude Code non-interactively with `-p` and asks for JSON output with `--output-format json`. That output is piped to `jq -r '.session_id'`, which extracts the session ID as a raw string, and the shell stores it in the variable `session_id`. The second line hands that value to `--resume`, so the new prompt goes to the conversation the first command started.

This pattern is the one to use when a script runs multiple conversations, because the alternative flag, `--continue`, only selects the most recent conversation.